A fourth grade teacher finds a handy AI app on her own and plans to upload her class roster with reading levels so that it can suggest groups. She assumes that the rules on student records cover the gradebook but not a chat window. The Claude Academy course AI Fluency for K-12 Educators corrects that assumption: data protections like FERPA apply to AI tools. The course's guidance is to use only district-approved tools for anything involving student information. Before uploading, the teacher finds out which tools her district has actually approved, and she keeps the roster out of any app that is not among them. The course counts this choice of tool and data as part of Delegation, the upfront decision about what to hand to AI.